Deny is the right answer to a paused Claude Managed Agents tool call when the client is running unattended. Otherwise the verdict can come from a person who is asked, or from a rule that the application defines. The developer implements this logic, for example as a Java function named `approve(event)`, whose outcome picks the result of the Anthropic Java SDK's tool confirmation event.

```java
BetaManagedAgentsUserToolConfirmationEventParams.builder()
    .toolUseId(call.id())
    .result(approve(event)
        ? BetaManagedAgentsUserToolConfirmationEventParams.Result.ALLOW
        : BetaManagedAgentsUserToolConfirmationEventParams.Result.DENY)
    .build();
```